`voyage-finance-2` and `voyage-law-2` are Voyage AI's domain-specific text embedding models, listed under the previous generation. `voyage-finance-2` is optimized for finance retrieval and RAG (retrieval-augmented generation) and has a context length of 32,000 tokens. `voyage-law-2` is optimized for legal retrieval and RAG, with a shorter context length of 16,000 tokens. Both produce embeddings of 1024 dimensions and offer no other size.